Kwame has no wish to hand-distribute every Claude Desktop release to a newsroom's sixty laptops. The data team's Linux hosts carry a preinstalled remote server and Claude Code for SSH remote sessions, and he worries that automatic updates will leave laptops ahead of those hosts.

With Claude Desktop 19.39161.1 or later and `sshHostProgramsPreinstalled` on, he can leave device updates on. The condition is that he installs each release's two programs on every host soon after the release. The new files go beside the old versions in `/usr/libexec/claude-desktop-ssh`, because laptops that haven't updated yet still need the old ones.

Kwame shouldn't skip a release. A few releases together can put a host's copy of Claude Code too far behind the device's own, and a device that finds no accepted version can't connect to that host. Devices on a version earlier than 19.39161.1 need their updates held instead.